The business-pulse skill, part of Anthropic's Small Business plugin, singles out one Shopify item as the most actionable thing in the pulse report: orders still unfulfilled past SLA (service-level agreement), meaning past their promised window. It says such orders belong near the top and gives three reasons. They are time-sensitive, they turn into complaints, and no other section of the pulse surfaces them.